When a request in a Claude conversation calls for something visual, what appears depends on the services the user has connected. A connected service whose interactive interface handles the request, such as an MCP app (an app built on the MCP Apps extension to the Model Context Protocol), is what Claude will use. Where no connector interface fits, Claude can generate a diagram, a chart or a simple interactive element from scratch for that question. These Claude-generated pieces are called custom visuals.